**I'm a PM who just got access to Claude Cowork. Is any plugin meant for my kind of work, and does it cover competitor research?**

The Product Management plugin is the one to look at. It helps you write feature specs, plan roadmaps and synthesize user research faster, and it also supports keeping stakeholders updated and staying ahead of the competitive landscape.

Competitor research is covered. The plugin comes with the `/competitive-brief` skill and other market-analysis skills, which are already structured to build a comparison matrix and score gaps. They are meant as a starting point that you can later adapt to your own practices. If your admin manages plugins and this one isn't available to you yet, a plain prompt still works for a competitive teardown.